A developer at an insurance analytics shop runs a mid-tier model for routine data cleanup. Now and then it reaches a tricky judgment call, and his workaround is to stop the run, paste the question into a stronger model and paste the reply back.

Claude Managed Agents offers an advisor for this. The Claude Cookbook recipe "Advisor: let a working agent consult a stronger model mid-turn" (July 2026) adds an advisor entry to the Managed Agents roster, which lets the mid-tier working model consult a more capable model inside a turn. He can read each consultation off the event stream and price it from the advisor thread's usage. His code should also handle the redacted delivery arm, as the recipe does, and not assume that every consultation arrives unredacted.